**Go has no sum types, so how does the Anthropic Go SDK let me put different kinds of tools in one `Tools` slice?**

It models each request union (a value that can take one of several shapes) as a struct. Every variant gets its own field, and the field name starts with `Of`. You fill in the one you want. For the bash tool variant of `ToolUnionParam`:

```go
tools := []anthropic.ToolUnionParam{{
	OfBashTool20250124: &anthropic.ToolBash20250124Param{
		Type: "bash_20250124",
		Name: "bash",
	},
}}
```

A single union value may have only one non-zero field, and that field is what gets serialized. To send two tools, create two `ToolUnionParam` elements instead of setting two `Of` fields on the same element.